**Recalculate rarely, send always**

An agent summarizes its own history before request 8 and again before request 20. The leftover token allowance is worked out twice, once at each replacement. Requests 8 through 19 all carry the first result unchanged, and request 20 onward carries the second. Lowering the number on every call is a mistake, and so is sending it only on requests 8 and 20. This number is the `remaining` field of `task_budget` in the Claude API, where task budgets are an advisory beta feature turned on with the `task-budgets-2026-03-13` header.